**Annotated listing: from a PDF on disk to Claude's answer, in Rust**

The program fragment below uses the Anthropic Rust SDK to upload a manual through the Files API and query it with the model `claude-opus-5-6`. It assumes an existing `client`. The numbered comments match the notes that follow.

```rust
use anthropic::Upload; // 1
use anthropic::types::messages::{ContentBlockParam, DocumentBlockParam};

let upload = Upload::from_path("manual.pdf").await?.content_type("application/pdf"); // 2
let file = client.files().upload(upload).await?; // 3

let question = MessageParam::user([ // 4
    DocumentBlockParam::from_file_id(&file.id).into(),
    ContentBlockParam::text("List the setup steps in this manual."),
]);
let params = MessageCreateParams::new("claude-opus-5-6", [question], 16000); // 5
println!("{}", client.messages().create(params).await?.text()); // 6
```

1. `Upload` sits directly under `anthropic`, while the content block types are found in `anthropic::types::messages`.
2. `Upload::from_path` prepares a file from disk. Because it is async and may return an error, `.await?` comes first and `content_type()` second.
3. The prepared upload is handed to `client.files().upload`. No beta header accompanies this call, since the Files API in this SDK does not need one.
4. A single user message carries both parts of the request: the block that refers to the file by ID, and the text block with the instruction.
5. `MessageCreateParams::new` receives the model name, the list of messages and the value `16000`.
6. The request travels through the Messages API with `client.messages().create`, and `.text()` on the result gives the text to print.

Two parts of the client share the work: `client.files()` handles the upload, and `client.messages()` handles the question.